Right after launch in Slack, Claude has no standing access to the company's issue tracker, data warehouse, or code, and that is the expected starting point. Each service Claude should work in gets connected as a follow-up step once the launch is done. For code, the organization grants repositories to the Claude GitHub App. This connect-after-launch sequence is how Claude Tag works on Team and Enterprise plans; separately, a member may allow Claude to use personal claude.ai connectors for that member's own requests.